**Bringing your terminal prompt into Claude Code**

Users who wanted their own terminal prompt inside Claude Code got a way to add it on August 7, 2025, when version 1.0.71 shipped a customizable status line. The data fed to that line grew during the same month: session cost info joined it on August 19, 2025 (1.0.85), and a value named `exceeds_200k_tokens` followed on August 22, 2025 (1.0.88). The slash command for setting up the status line was `/statusline`.